# Imports from `@modelcontextprotocol/ext-apps/server`

`@modelcontextprotocol/ext-apps/server` is the server half of the JavaScript MCP Apps SDK, whose 1.x line pairs with the 1.x MCP SDK. A server that adds an MCP App, meaning interactive UI rendered inside a Claude conversation, imports three names from it: `registerAppTool`, `registerAppResource` and `RESOURCE_MIME_TYPE`. That line joins the existing imports of `McpServer`, `StreamableHTTPServerTransport` and `createMcpExpressApp`, which come from `@modelcontextprotocol/sdk`.

```js
import { McpServer } from '@modelcontextprotocol/sdk/server/mcp.js';
import { StreamableHTTPServerTransport } from '@modelcontextprotocol/sdk/server/streamableHttp.js';
import { createMcpExpressApp } from '@modelcontextprotocol/sdk/server/express.js';
import { registerAppTool, registerAppResource, RESOURCE_MIME_TYPE } from '@modelcontextprotocol/ext-apps/server';
```